A consultancy builds invoice-extraction tools for clients who each run on a different cloud. Its lead developer would like one model everywhere instead of tuning prompts for a different model per client.

Claude Haiku 5.5 fits, since it is built for extraction and offered on seven platforms. The model ID depends on where the request goes:

| Platform | Model ID |
| :---- | :---- |
| Claude API | `claude-haiku-5-5` |
| Amazon Bedrock | `anthropic.claude-haiku-5-5` |
| Amazon Bedrock (bedrock-runtime) | `global.anthropic.claude-haiku-5-5` |
| Claude Models on Google Cloud (Google managed) | `claude-haiku-5-5` |
| Microsoft Foundry | `claude-haiku-5-5` |
| Claude Platform on AWS | `claude-haiku-5-5` |
| Claude Models on Google Cloud (Anthropic managed) | `claude-haiku-5-5` |

Only the two Amazon Bedrock entries carry a prefix. The developer stores the model ID as a per-client setting and fills it in from this list.